Agent Skills is an open standard published by Anthropic. Anthropic's stated belief is that skills, like MCP, should be portable across tools and platforms, meaning the same skill should work whether someone is using Claude or another AI platform. The company also acknowledges an exception: some skills are designed to take full advantage of a specific platform's capabilities, and their authors can note this in the skill's compatibility field.